**Running the gateway and the bootstrap server on separate hosts**

At a university, the identity team hosts the service that hands out Claude Desktop settings, while a research computing group runs the inference gateway on its own domain. Tomás, who administers both, wants to know whether the settings can point at that other domain.

They can when `bootstrapOidc` is supplied, the key used with a separate identity provider. The settings service is a bootstrap server, an HTTPS endpoint that returns each user's configuration as JSON. Without `bootstrapOidc`, origin pinning requires the inference base URL keys, such as `inferenceGatewayBaseUrl`, to share the `bootstrapUrl` origin. With `bootstrapOidc`, the bootstrap server and gateway are independent hosts that Tomás controls, so pinning is disabled and the response can name any HTTPS host.

In this mode, the bootstrap server's integrity is the only control on where inference traffic is sent.